A refactor or any other change that spans several files is a good moment to see Claude Code's intentions up front. Reviewing a full proposal before a single file moves helps you build trust in what Claude is about to do. For that reason, the recommended starting permission mode for multi-file work is plan mode, reached by pressing Shift+Tab until you see "plan".